A moving company's dashboard shows a green light once its script finds a refusal for `api.example.com` and no permit naming that host. Claude in the dispatch channel reaches the host anyway.

The script, built on the beta Claude Tag API for Claude Enterprise organizations, looks at too little. A complete search for exceptions covers:

* Allow entries in every Bundle, including wildcards such as `*` and `*.example.com`
* Credentials in every Bundle
* Each channel's own Bundle
* Each channel's environment, which controls some requests that domain entries don't cover

Two gaps can't be closed by code. The API can't read a channel's own Bundle, so someone has to open it in claude.ai. Entries whose `read_only` field is `true` can also have a priority that the API doesn't show, which changes their place in the order of precedence.